A litigation partner is asked by junior associates whether AI could help with filings. Her worry is simple: a brief that is mostly correct can still fail in front of a judge, and she wants to know whether model development is heading toward that standard.

Anthropic's July 8, 2026 article on Thomson Reuters addressed this directly. It said that longer-horizon work, better context management and dependable tool calling across an agent's chain of tasks are the directions models like Claude Fable 5 are being built around. Joel Hron, CTO of Thomson Reuters, saw that as the frontier worth pushing on next for work that ultimately has to hold up in court. The article's reasoning was that professional AI has to work in environments where being almost right is not good enough. Hron also stressed that the human professional "is still the one who is accountable for the end work product."